**Our fleet on the Claude API mixes older and newer models, including Claude Opus 4.6, Claude Sonnet 4.6 and Claude Haiku 5.5. Will the `compaction` parameter work across all of them?**

All three are supported. On-demand compaction, where your app requests a conversation summary with the `compaction` parameter, is in beta on the Claude API's Messages API and needs the `compact-2026-09-04` header. Check the rest of your fleet against the full Claude API list:

- **Claude Fable:** 5.2, 5.1, 5
- **Claude Mythos:** 5.2, 5.1, 5, and Claude Mythos Preview
- **Claude Opus:** 5.6, 5.5, 5, 4.8, 4.7, 4.6
- **Claude Sonnet:** 5.6, 5.5, 5, 4.6
- **Claude Haiku:** 5.5

This list covers the Claude API specifically. Other platforms, such as Amazon Bedrock, have their own supported models.